# Replay or re-point: comparing two ways to resume a message thread

Message Threads, a beta of the Claude Messages API (header `message-threads-2026-08-12` on each request), let a client continue a server-held conversation from a response `id`. Each `id` can be continued once. When a continue request fails, there are two main ways to get the conversation moving again.

**Replay** means sending the whole conversation from your own copy, with `system` and `tools`, in a new request with `"thread": {"type": "create"}`.

**Re-pointing** means keeping the thread and setting `previous_message_id` to a different response `id`.

| Error | Re-point to | Role of replay |
| --- | --- | --- |
| 404 `thread_not_found` | Nothing | The fix |
| 400 `thread_already_continued` | The latest response `id` | Fallback if that `id` never reached you |
| 400 `thread_continue_in_flight` | The other request's `id`, after waiting for it | An alternative to waiting |

Re-pointing depends on holding the right `id`. If a continue stream drops before `message_stop`, you send the same continue request again; should that return `thread_already_continued` or `thread_continue_in_flight`, replay.

The three errors in the table belong to a set of five. The other two, `thread_fingerprint_mismatch` and `thread_unsupported_request`, are also 400s, which leaves `thread_not_found` as the only 404. Those two concern the request's fixed fields and features, so picking another `id` is not their remedy. The API returns each of the five before running the model. The rejected call therefore spent no tokens, and the thread is in the same state as before the call.